The phrase "by topic, not by app" tells Claude Cowork how to group the results of a message sweep, a roundup of unread Slack, Teams and Gmail messages. One conversation often spans a Slack thread, a Teams ping and an email. With this instruction in the prompt, those pieces collapse into a single item, and the user replies once instead of three times.